An organization that wants both aggregated Claude usage figures and per-event records has two provisioning jobs, with different keys for each. The aggregated side is the analytics family, made up of the Claude Enterprise Analytics API and the Claude Code Analytics API. The per-event side, set up on its own to answer a different kind of question, is the Compliance API.